On her first week at a nonprofit, Ingrid has two questions: where the grant report file is kept, and what the organization's rule on travel expenses says.

Anthropic's Enterprise Search plugin weights these differently. Its source-management skill treats "Where's the doc for..." as a document query and ranks cloud storage first, as the primary document storage. The wiki or knowledge base follows, then email (docs shared via email), chat (docs shared in channels) and the task tracker (docs linked to tasks).

"What's our policy on..." is a factual or policy query. Here the wiki or knowledge base comes first because it holds official documentation, then cloud storage (policy docs, handbooks), email (policy announcements) and chat (policy discussions). For both of Ingrid's questions, the skill tells Claude to use the order to weight results, not to skip sources.